**Before I spend the afternoon rewriting prompts: what's the likeliest reason a Claude Messages API agent rarely requests more than one tool per turn?**

Most often it's the conversation history. Claude 4 and later models make parallel tool calls by default when a request benefits from multiple tools, and incorrectly formatted tool results are the most common reason that behavior fades. Inspect the messages you send back. Every `tool_result` answering one assistant turn belongs in a single user message. If your loop appends a separate user message per result, that pattern "teaches" Claude to avoid parallel calls.

Async tools, an optional feature for slow custom tools, have one exception: only each call's first `tool_result` follows this rule. If the history is correct, look at prompt strength next.